**Q: What exactly makes chart verification pass in the initiating-coverage skill?**

A: Two conditions must both be true. The `verify_charts()` function, run in Step 6 of Task 4 of this skill in the equity-research plugin of Anthropic's financial-services repository, needs all four mandatory charts (chart_03, chart_04, chart_28 and chart_32) to be present. It also needs the total chart count to fall between 25 and 35, inclusive.

```python
if all_mandatory_present and 25 <= len(chart_files) <= 35:
    print("✓ VERIFICATION PASSED - Ready for Task 5")
else:
    print("✗ VERIFICATION FAILED - Review missing charts")
```

Here `chart_files` holds the files that start with `chart_` and end in `.png`. A set of 30 charts that lacks one mandatory chart fails, and so does a set of 24 or 36 charts that includes all four.